**Recipe: adding eager input streaming to a Ruby tool for Claude**

Goal: a Ruby application streams requests to the Claude API, and one user-defined tool accepts long documents. Eager input streaming lets that input arrive as it is generated instead of after the whole parameter is finished.

**1. Enable it.** In a `BaseTool` subclass, used with the Tool Runner (beta), add:

```ruby
tool_options eager_input_streaming: true
```

Outside `BaseTool`, the setting is a field on the tool param type. The Go, Java, Ruby, C# and PHP SDKs all provide it, under the spellings `EagerInputStreaming`, `.eagerInputStreaming(true)`, `'eagerInputStreaming' => true` and `eager_input_streaming:`.

**2. Validate inside `run`.** `BaseTool` does not reject input that lacks a required field, a gap it shares with Java's annotated classes and Go's struct tags. Check the input against the schema at the top of `run`. If that check cannot be added, remove the line from step 1.

**3. Gate execution on the stop reason.** Tools run only when `stop_reason == "tool_use"`. A response that stops on `max_tokens` is retried with a higher `max_tokens`, and one that stops on `model_context_window_exceeded` needs a shorter conversation. No tool runs in either case.

**4. Guard parse errors.** Handle the exceptions that arise when the JSON is completely unparseable.

**5. Choose the recovery.** With the `tool_use` block available, answer it with an error `tool_result`. Without it, re-issue the request.

Steps 2 to 5 are the four safeguards that any client of `eager_input_streaming` needs, whatever its language.